# `example_search_users` and `example_get_user` compared

The single-file server in the Node/TypeScript MCP Server Implementation Guide (SDK v2), from the mcp-builder skill in Anthropic's anthropics/skills repository, wraps a placeholder "Example API" with exactly two tools. Both are available over stdio, the default, and over Streamable HTTP when `TRANSPORT=http` is set.

| | `example_search_users` | `example_get_user` |
|---|---|---|
| Purpose | Finds users by name or email | Fetches one user by ID |
| Input | `z.strictObject` with `query`, `limit`, `offset`, `response_format` | `z.strictObject` with `user_id` |
| `outputSchema` | None | `UserSchema` |
| Upstream path | `users/search` | `` `users/${encodeURIComponent(user_id)}` `` |

The search tool has the richer input. Its `query` string is 2 to 200 characters long, `limit` is an integer between 1 and 100 with a default of 20, and `offset` is an integer no lower than 0 with a default of 0. The `response_format` field accepts "markdown" or "json" through `z.enum(ResponseFormat)` and falls back to markdown. Every field is explained with `.describe()`.

The lookup tool always answers in JSON. It returns the parsed user twice, once as `structuredContent` and once as text produced by `JSON.stringify`.

Each description refers to the other tool. The search description tells the caller to fetch the next page by calling again with `next_offset`, and it maps plain requests to arguments, such as `"Find people on the marketing team" -> query="marketing"`. It closes with "Use example_get_user instead when you already have a user ID." The lookup description reads "Get one Example user by ID. Use example_search_users to find IDs."

Annotations, the hints that describe a tool's behavior, are identical on both:

```typescript
annotations: { readOnlyHint: true, destructiveHint: false, idempotentHint: true, openWorldHint: true }
```